Amara has just cloned the Claude Agent SDK email-agent demo for her design studio. She wants a new one-click chat button that files old newsletters, and she does not know where the code belongs or where to look after a run fails.

These buttons are Actions, and each is backed by an action template, a TypeScript file in `agent/custom_scripts/actions/`. The layout looks like this:

```
agent/custom_scripts/
├── actions/
│   ├── archive-old-newsletters.ts
│   └── forward-bugs-to-engineering.ts
├── types.ts
└── .logs/
    └── actions/
```

Her new template goes in `actions/`, with a descriptive name in the style of `archive-old-newsletters.ts` or `forward-bugs-to-engineering.ts`. The shared type definitions live in `agent/custom_scripts/types.ts`. When a run misbehaves, she opens `agent/custom_scripts/.logs/actions/`, where action execution logs are stored as JSONL.